Files written to your bucket in the past aren't locked to the expiry period that applied when they arrived. With Enterprise Frontier Safeguards (beta) customer-owned storage on Amazon S3, an updated period for Safety Case files and team responses applies to existing files as well. If you cut the period from the 2,555-day default to something smaller, older files can expire and earlier versions can disappear. Consider that before editing `ReviewExpiryDays` in CloudFormation or `review_expiry_days` in Terraform.